Tomasz saves captured terminal output into TOML files from a Python script. Some strings come out garbled, and those that begin with a color code crash the script.

If he uses toml 0.10.2, the run1-toml difference report in Anthropic's code-migration-kit-with-claude-code describes both symptoms, verified by executing the Python original. The library's `_dump_str` function mishandles control characters in two ways. With an embedded control character it produces malformed TOML, because the escape backslash is dropped. With a leading control character it crashes:

```python
_dump_str('a\x01b')  # "ax01b"
_dump_str('\x01')    # IndexError
```

The report verified the IndexError for `'\x01'`, `'\x1b[31m'`, `'\x00'` and `'\x7f'`. Tomasz can therefore look for strings that start with a control character to explain the crashes, and for control characters inside strings to explain the garbling.